A game studio's developer runs a story assistant on the Claude API. Its tools stay the same for all players, while each player's conversation is separate. With one reuse marker deep in the conversation, the stored work matches only requests that repeat that same conversation.

Prompt caching allows up to four cache breakpoints in total in a request. A breakpoint is a block whose `cache_control` field is set to `{"type": "ephemeral"}`, and Claude caches its work up to and including that block. The developer places one breakpoint on the last tool definition and another partway through the conversation history, on an assistant message. When a request repeats the same tools but brings different messages, the content up to the first breakpoint is still identical. Several breakpoints give this flexibility in what is cached when different parts of a request change.